Anthropic may have no room at a given moment for a particular External Storage, the Claude API's beta resource for a bucket in an organization's own cloud account. When that happens, the request fails with HTTP status 400, and the caller should reach their Anthropic account team. The error details identify the request field at fault in a string called `field`. This condition has the error code `storage_capacity_reached`, and its `details` take this shape:

```
details: BetaStorageCapacityReachedErrorDetails
  error_code: "storage_capacity_reached"
  field: string
```